**Q: I stream through `parse(stream=...)` today. What's the 1.x way, and are there other argument-level breaks like it?**

Switch those calls to `messages.stream()`, because `parse(stream=)` breaks on the `anthropic` Python SDK 1.x. Three related changes belong in the same pass:

- `compaction_control` has to be replaced by server-side compaction.
- Raw bytes passed as `body=` now go in `content=`.
- Any `isinstance` check against `Stream` must be retargeted.

All four are breaking changes, so each one needs an edit when you move from 0.x to 1.x. After making them, search the code again for `stream=` on `parse` calls, `compaction_control`, `body=` and `Stream`, and make sure you can explain every remaining hit. Then run your type checker and any tests that work without credentials.